An open-source maintainer ships a command-line database tuning advisor, and users connect it to Claude however they like. He is tired of keeping a table of which model allows lowering effort mid-conversation on which platform, and wants one default.

Claude Opus 5.5 is that default. It alone supports per-message effort, the beta that sets a new level through a `system` message, on every listed platform: the Claude API, Claude Models on Google Cloud (Anthropic managed and Google managed), Microsoft Foundry (hosted on Anthropic and hosted on Azure), Amazon Bedrock, Amazon Bedrock (`bedrock-runtime`) and Claude Platform on AWS. Claude Sonnet 5.6, by comparison, is missing from the Amazon Bedrock list.

One branch remains in his code. The value `mid-conversation-output-config-2026-07-01` is a beta header, except on `bedrock-runtime`, where it goes in the body's `anthropic_beta` array.